Running a Claude Enterprise MCP tunnel right at the tunnel client limit calls for an adjustment when the tunnel stack is installed with Helm. If you have to operate at that limit, the thing to change is the install's rollout strategy. It is a consideration that goes along with applying changes, such as deploying a new setting or route.